# Troubleshooting Code sessions in Claude Desktop behind a sandboxed launcher on macOS

These entries cover Claude Desktop on 3P on a Mac where a corporate launcher (the organization's program for starting Claude Code) runs Claude Code inside the organization's own sandbox, such as a `sandbox-exec` profile.

**Shell commands fail with `sandbox_apply: Operation not permitted`.** This can happen while Claude Code's own sandbox is still on. Set `"sandbox": { "enabled": false }` in the device's Claude Code managed settings. From then on, only your sandbox confines shell commands. Because the setting covers every Claude Code session on the device, a session that starts without the launcher has no sandbox.

**Replies worked, then began to fail until the user selected Try again.** An expired gateway token that the launcher set produces this pattern. Claude Code can renew the token itself, but only with an HTTPS gateway address and Claude Desktop 18.35363.0 or later.

**Claude Code can't reach the gateway or save files.** Compare the profile with the minimum that Claude Code needs. It must allow connections to the gateway and to `/private/var/run/mDNSResponder`, which is used to look up the gateway's name. It must allow writes to the project folder, `~/.claude`, `~/.claude.json` with its `.lock` and `.tmp.*` files, `$TMPDIR`, `/private/tmp/claude-<uid>/`, and `/private/tmp/claude-*-cwd`.

**`git init`, `git clone`, `git remote add`, or `git worktree add` fails.** This is the expected result of protecting the repository's Git configuration. The profile should keep commands from writing `.git/config` and `.git/hooks` and from moving `.git`, matched by pattern instead of one full path. Claude Code's own sandbox does the same and denies other paths there too. Commands that run those four Git operations fail once the rules are in place.